**Q: We use Bedrock with a named AWS profile. If I open a Code session over SSH from Claude Desktop, it forwards my laptop's AWS credentials to the server, doesn't it?**

It doesn't. Claude Desktop v7.37095.0 (2026-11-24) added Code sessions over SSH to Linux and macOS hosts for third-party (3P) deployments that use Bedrock with a named AWS profile. In those sessions, Claude Code signs in with the host's own profile of the same name, and your computer's AWS credentials are not sent.

For example, if your deployment names a profile `dev-bedrock`, Claude Code uses the `dev-bedrock` profile that exists on the SSH host. Administrators can limit which hosts people can open with `sshHostAllowlist`.